**Fable and Mythos support**

Fable and Mythos are two Claude model families named as supported in Anthropic's Claude Platform tutorial on thinking across tool calls, which builds an inventory agent that reasons between its tool calls. Fable contributes three IDs: `claude-fable-5-2`, `claude-fable-5-1` and `claude-fable-5`. Mythos contributes four: `claude-mythos-5-2`, `claude-mythos-5-1`, `claude-mythos-5` and `claude-mythos-preview`. They are listed alongside Opus, Sonnet and Haiku models.